AWS SSO credentials can expire while a Claude Code session on Claude Platform on AWS is still running. To have Claude Code repeat the login and retry rather than fail, store the login command in a settings file, for instance `~/.claude/settings.json`, under the key `awsAuthRefresh`:

```json
{
  "awsAuthRefresh": "aws sso login --profile my-profile"
}
```

The same command is executed in a second situation: at launch, if the AWS credentials already present can't be validated by Claude Code.